One value, placed in one of two spots, gets two libraries to accept ES256 signatures on ID tokens from a Claude sign-in, a Beta Service. With `openid-client` v5, the spot is the client's metadata. With NextAuth.js v4, it is the `client` option of the provider. In either case the value is `ES256`, which matches Anthropic's default algorithm, and the setting to assign it to is `id_token_signed_response_alg`.